**Standard input, three variables, no arguments**

Code that filters traffic on Claude Code's self-hosted Agent Proxy can't look to command-line arguments for the request, since it gets none; the HTTP/1.1 request arrives on standard input. No shell launches it, its current directory is `/`, and it has the proxy account's identity. Only `CLAUDE_AGENT_PROXY_REQUEST_ID`, `CLAUDE_AGENT_PROXY_BODY_TRUNCATED` (`1` or `0`), and `PATH=/usr/local/bin:/usr/bin:/bin` are in its environment, and it is never given the session's credential. This is the runtime of the request hook, the executable named `request`.